**Q: Almost everything else in the SDK has a `create` method, so I assumed `client.beta.sessions.resources.create` would attach a resource to my Managed Agents session. Why can't I find it?**

For session resources the method is named `add`, not `create`. In the Anthropic TypeScript SDK, `client.beta.sessions.resources.add` attaches a resource to a beta Managed Agents session. It sends POST `/v1/sessions/{session_id}/resources` and returns `BetaManagedAgentsFileResource`.

```ts
client.beta.sessions.resources.add(sessionID, { ...params })
client.beta.sessions.resources.list(sessionID, { ...params })
```

To see the session's resources afterwards, call `list`. It sends GET to the same path, `/v1/sessions/{session_id}/resources`, and returns `BetaManagedAgentsSessionResourcesPageCursor`. Both `add` and `list` take the session ID as their first argument.